Having written custom tools for Claude before, a developer at a language-tutoring startup starts hand-building an entry to describe her browser to the model. The agent is meant to collect exam dates from test-center websites, and she already has a provider's driver, the object that operates the browser.

With the browser and computer toolsets, in beta in Anthropic's Python and TypeScript SDKs, the driver instance itself is the entry in `tools` for the tool runner. With `client` as the Anthropic client and `browser` as the driver instance, the Python call is:

```python
runner = client.beta.messages.tool_runner(
    model="claude-opus-5-6",
    max_tokens=1024,
    tools=[browser],
    messages=[{"role": "user", "content": "List the next exam dates on example.com."}],
)
```

TypeScript follows the same rule: `tools: [browser]` inside the `client.beta.messages.toolRunner` call. The runner never closes the instance, so she closes it herself when the work is finished.